After scanning her team's web service, a tech lead reads that nobody was asked about memory-safety bugs in one part of the code, and she wants to know who made that call. In the Claude Security plugin for Claude Code, this comes from `coverage.prunedBuckets`. Each entry is a group's (or component's) name followed by `:memory-and-unsafe`, the research lens that group went without. The workflow decided this from the language alone, before briefing the group's researchers, because it took the code to be all in managed languages. It uses the changed files' extensions on a changes or commit scan and the inventory's language on a codebase scan. The report spec allows only that reason. The report may not add that the lens does not apply to such code, or describe the prune as something the researchers or the panel did. A group with no entry kept the lens.